# Field reference: identification and finding in the NCR contract

An NCR, or nonconformance report, is the record that the `ncr-writeup` skill hands to `root-cause-capa` in Anthropic's claude-for-manufacturing plugin. Its contract, `shared/contracts/ncr.md`, gives every field a behavior such as "Required" or "Degrades." This reference covers the first two groups of fields.

## Identification

| Behavior | Fields |
|---|---|
| Required | `contract_version`, `ncr_ref`, `site`, `part_number` / `part_number_verbatim`, `found_by`, `found_at`, `disposition_pending` |
| Degrades (string or null) | `part_revision`, `production_wo` / `production_wo_verbatim`, `lot_number` / `lot_number_verbatim`, `operation` |

The `found_at` value is a timestamp with zone. The boolean `disposition_pending` stays true until a disposition is decided elsewhere. The lot number drives traceability scope, and `operation` names the routing step at which the issue was found. The production work order is held in `production_wo` and is never named `work_order`, since a maintenance work order is a different record.

## The finding

Four fields in this group are required: `condition_found` for the observed condition, the boolean `is_subjective`, `qty_found`, and its unit of measure, `uom`. The `measurements` list is marked "Degrades," and each of its objects holds characteristic, measured, nominal, tolerance, uom, gage and source_ref.

Although `qty_found` is required, its type is number or null. It is null when the underlying record does not say how many parts were found, and a number is never filled in to close the gap. A null makes `qty_found_reason` required, and that string says what the record holds instead. The contract's sample reads: "NCR-2026-0141 records no count; its only figure is one measurement in free text".